**Fixing model versions behind an Agent Platform gateway**

Putting an LLM gateway (an organization's proxy to the model provider) between Claude Code and Google Cloud's Agent Platform doesn't change how model versions are pinned. One variable exists for each of Opus, Sonnet, and Haiku. Be aware that background tasks such as session titles also move to whichever model you pin for Haiku. The names to set are `ANTHROPIC_DEFAULT_OPUS_MODEL`, `ANTHROPIC_DEFAULT_SONNET_MODEL`, and, for the pin that takes over the background work, `ANTHROPIC_DEFAULT_HAIKU_MODEL`.